# Two engineers plan a move onto a shared EFS bucket

Dana and Ravi run two Claude Platform workspaces under Enterprise Frontier Safeguards (EFS, beta). Each keeps its Sealed Safety Data in its own Amazon S3 bucket through customer-owned storage. They plan to use the Admin API to move both workspaces to one new bucket.

**Ravi:** I'd detach the old buckets, then attach the new one.

**Dana:** Leave them attached. Detaching first can send new Sealed Safety Data to Anthropic-managed storage. We register the new bucket, activate it, and send each workspace's attach request with the new ID. Where `transcripts_storage` names an old bucket, it gets the new ID in the same request.

**Ravi:** Any admin credential will do?

**Dana:** Check its organization first. The first attach that succeeds ties the bucket, its name, its KMS key, and its IAM roles to that organization. Treat it as permanent.

**Ravi:** Suppose an attach fails. Are we half moved?

**Dana:** Look at `error.details.error_code`. With one of the documented attach codes, nothing changes unless `message` lists saved changes.

**Ravi:** And when it succeeds, the bucket reads `active` and we're done.

**Dana:** An attach isn't immediate, and neither that status nor reading the workspace back confirms it. For the first workspace, we watch for new objects under `slab/` or `safeguards-data/slab/`. Until 10 minutes after the first one arrives, we send only test requests with no sensitive data, because Anthropic's servers don't all update at once.

**Ravi:** Same check for the second workspace?

**Dana:** It won't work. The first workspace is already writing there, so new objects prove nothing, and we ask our Anthropic account team before sending real traffic. If we later add a workspace that had no safety data bucket, its data might go to Anthropic-managed storage until the attach takes effect.